**`allow_mcp_servers: true` or per-domain `allowed_hosts` entries**

`allow_mcp_servers: true` is one of two ways to let an agent's MCP servers work when its Claude Managed Agents environment has `limited` networking. The alternative is to put the domain of every declared MCP server into `allowed_hosts`.

```yaml
allow_mcp_servers: true
```

One of the two is required whenever the agent config declares MCP servers under `limited`. If neither is in place, creating a session fails with a 400 error, and the error names the hosts that were blocked.